Scientists anywhere in the world who want to delegate biomedical research tasks to an AI agent can do so freely at biomni.stanford.edu. The address hosts Biomni, the Claude-powered agent developed by Stanford researchers. According to Anthropic's case study, it is the Biomni team's collaboration with Anthropic that made the agent freely available.